**Hi! I have a folder of CSVs and Python scripts. Could Claude count rows, hunt for a string, and archive my data directory if I give it shell access?**

All three are common file operations for Claude's bash tool, which lets Claude request shell commands that your own application runs.

To process data, such as getting line counts and sizes for the CSVs:

```bash
wc -l *.csv && ls -lh *.csv
```

To search the Python files for a pattern:

```bash
find . -name "*.py" | xargs grep "pattern"
```

To back up the data directory as an archive:

```bash
tar -czf backup.tar.gz ./data
```

Since your application runs whatever Claude requests, run the session in an isolated environment such as a container or virtual machine, and treat each command as untrusted input.